Two status codes separate a malformed plugin marketplace ID from one that cannot be found. A `400` comes back when the value is missing its `marketplace_` prefix. A `404` comes back when the prefix is present but the ID resolves to nothing, or when the marketplace belongs to a different organization. The Plugins API for Claude Enterprise organizations applies these rules to the `marketplace_id` in a request.